The tres-rollup-review skill (TRES Finance plugin for Claude Code) passes a candidate rollup rule's object verbatim as the `$rule` variable of the `subTransactionRollupRulePreview` query:

```graphql
subTransactionRollupRulePreview(rule: $rule, startDate: $startDate, endDate: $endDate, interval: $interval)
```

The object has the same camelCase shape as the create mutation. It carries `internalAccountId` and `assetId`, then `platform`, `balanceFactor` and `fees` written as enum names such as `OUTFLOW` or `ONLY`. Any `methodIds`, `subtxType`, `minAmount`, `maxAmount` or identifiers that the candidate has are included as well.